A live trivia host built on the Claude API freezes its input box whenever it condenses old rounds, and it uses the pause to tidy earlier messages. Players dislike the wait.

On-demand compaction (beta `compact-2026-09-04`), requested with `"compaction": {"type": "summarize"}`, can run in the background. While the compaction request is in flight, the app keeps taking turns against the full history, and it must not edit anything already sent. New questions and answers are appended, and the tidying step has to go.

When the signed `compaction` block holding the summary arrives, the next request drops exactly the messages that were sent for compaction from the front of the history and puts the block first. Everything appended since stays, thinking included, and keeps verifying on models with preserved thinking, where each thinking block is checked against the conversation before it.